**If Step 4 never finished, does the clinical-trial-protocol skill refuse to concatenate rather than stitch together a partial protocol?**

Yes. In the clinical-trial-protocol skill from Anthropic's anthropics/healthcare repository, the Step 5 instructions tell Claude to read `waypoints/02_protocol_metadata.json` first. When `step_4_status` is not "completed", Claude is to show this error and exit:

```
Error: Step 4 must be completed before concatenation.
Phase 4 status: [current status]

Please complete Step 4 to generate final protocol sections (9-12).
```

A missing section file triggers the same kind of stop. If `02_protocol_foundation.md`, `03_protocol_intervention.md` or `04_protocol_operations.md` is absent from `waypoints/`, the error reads "Required protocol section files not found.", lists the three expected files, and asks the user to make sure Steps 2, 3 and 4 are completed.